**Decision guide: what CONTRIBUTING.md says to do in anthropics/claude-code-playground**

This guide covers four situations that can arise around anthropics/claude-code-playground, the playground of Claude Code setups, skills and demos shared by the Anthropic DevRel team.

**You work outside Anthropic and want to change or extend something.** The recommended course is to build on it in your own repository. The project is not accepting outside contributions yet, since the DevRel team shares it as-is and lacks the capacity to review outside changes. Your pull request may be closed unreviewed. Should the team accept it, the CLA check asks you to sign the Contributor License Agreement first.

**You are Anthropic staff and a checklist item is unclear.** Every item in `_template/PREFLIGHT.md` has to be worked through when adding an entry. Anything short of a clear yes means you stop and ask, and you do so before opening a pull request.

**Your entry needs a dependency.** Put it inside the entry's folder, next to the entry's instructions and licensing notes. Entries are self-contained, so dependencies, package manifests and tooling are not added at the repository root.

**You would like to automate publishing.** Staff are told not to. CONTRIBUTING.md rules out adding CI jobs, bots, webhooks, hooks or scheduled tasks that either push to the public repository or open pull requests against it.